**The "report every issue you find" prompt without a second step**

The coverage-focused code-review prompt for Claude Sonnet 5 tells the model to report every issue it finds and not to filter for importance or confidence, stating that "a separate verification step will do that." The prompt does not depend on such a step existing: it can be used in a harness that has no actual second step. Even so, moving confidence filtering out of the finding step, where the model identifies issues, often helps.